**Register a new issuer** adds an identity provider for a confidential client in signing in with Claude (beta). Click it on the app's **Client authentication** tab in the Claude Console, fill in the details, and click **Register**. The identity provider is the issuer that signs your back end's tokens, with AWS, Google Cloud, and Kubernetes as examples. A different OpenID Connect (OIDC) provider can serve as a federation issuer, provided that it lets you set the JWT's audience.